**Retiring an old setup by its ID**

Priya maintains data pipelines and has a leftover environment named `python-data-analysis` that her team has replaced. Her workaround so far has been a note in the team wiki saying "please don't use this one." She wants to retire it on the platform itself.

The Claude API has a beta endpoint for this, Archive Environment. An environment is the API resource that represents either a cloud or a self-hosted environment, and each one has an ID. Archiving is a POST request with that ID in the path:

```
POST /v1/environments/{environment_id}/archive
```

For Priya's environment the path becomes `/v1/environments/env_011CZkZ9X2dpNyB7HsEFoRfW/archive`. The documented example requests include the beta header `anthropic-beta: managed-agents-2026-04-01`. Once the call succeeds, the archived environment cannot be used to create new sessions.